Three days after a database hiccup, a platform engineer notices the incident thread has gone silent and worries the assistant in the channel will quietly tidy it away. Anthropic's On-Call Kit (anthropics/oncall-kit on GitHub) doesn't allow that. In its incident state machine, an active incident moves to the stale state when it has been quiet past the policy window. Claude may raise the stale flag only when it sees three independent signs of abandonment, and it posts that evidence together with the flag. The kit describes the flag as "a nudge, never a closure." To bring the incident back, the engineer just posts an update, and a human update returns it to active. If the work really is over, a human closes it from the stale state; Claude does not.